**`CLAUDE_CODE_ENABLE_PROMPT_SUGGESTION=false`**

`CLAUDE_CODE_ENABLE_PROMPT_SUGGESTION` is a Claude Code environment variable that, when set to `false`, turns off prompt suggestions. These are the grayed-out predictions that appear in the prompt input. The variable takes precedence over the `promptSuggestionEnabled` setting, which is the value written by the **Prompt suggestions** toggle in `/config`.

```bash
export CLAUDE_CODE_ENABLE_PROMPT_SUGGESTION=false
claude
```